**Cloud vendor profile with an empty GCP credentials file path**

**Cloud vendor profile** is an option for **Credential kind** in the in-app configuration window of Claude Desktop on 3P (19.9903.0 or later). With the provider Claude Models on Google Cloud (Anthropic managed), which is the Claude API run by Anthropic and billed through Google Cloud, choosing this option and leaving **GCP credentials file path** empty makes the app use the user's Application Default Credentials. Those are the credentials that the gcloud CLI saves on the device when the user runs `gcloud auth application-default login`. The same option serves the credentials file method when a path is entered.